**Timeline of a CMEK rollout, with the point of no return marked**

This timeline follows a key through customer-managed encryption keys (CMEK) setup on Claude Platform on AWS, where an AWS KMS key in your account protects a workspace's data.

**Stage 1, in AWS.** The key is created together with its key policy, the document that says who may use it.

**Stage 2, in AWS.** Someone copies the key's ARN.

**Stage 3, in the Claude Console.** The ARN is added as an encryption key.

**Stage 4, in the Claude Console: the point of no return.** On the Data retention page, an admin chooses the workspace from the dropdown at the top, picks the key under **Encryption key**, and clicks **Save**. A checkbox asks for confirmation that the CMEK documentation has been read, and **Confirm** follows. Success shows as **Workspace settings updated.**

During this stage the key is exercised with a single encrypt call and a single decrypt call. A mistake made in the policy at stage 1 therefore comes to light here, and it may appear as a KMS access error.

**After stage 4.** Four things hold from now on:

- The workspace keeps this key. Removing it and exchanging it for another are both impossible.
- Access Transparency is on for the workspace. Attaching enables it if it wasn't enabled already, and there is no way to disable it.
- CloudTrail logs the calls made to the key once the key takes effect.
- The protected data depends on the key's existence. If the key is deleted, Anthropic has no means of recovering that data.